"I set that value from code, so why is it different today?" A developer at an orchestra's ticketing office finds that Claude's instructions in #box-office no longer match what her deploy job sent last week. The job reported no errors.

Her job uses the Claude Tag API, a beta for Claude Enterprise organizations that manages Claude Tag, Claude's role as a teammate in Slack. The settings it writes are the same ones that people can change in claude.ai or in Slack. Timing settles any conflict: the later change wins, whichever of the three places it came from. A value gets no extra protection for having arrived through the API, so a colleague's edit made after her deploy replaced it.

She can expect such drift and resend her values, or use Claude Tag read-only mode, which stops most manual changes.